**Q: If I connect Coinversa Pulse to Claude, could it end up placing trades or asking for my wallet keys?**

According to its Claude marketplace listing, no. Coinversa Pulse offers over 100 tools, and the listing describes all of them as read-only. It makes three specific statements: Coinversa "never places trades, never touches funds and never asks for wallet keys." The tools retrieve Hyperliquid market data and analytics for Claude to work with. The listing also carries a disclaimer worth keeping in mind when you read the answers: what the plugin provides is "Market data and analytics only, not investment advice."